How long do translators take to answer the subtitle agent once it stops for input? A video-localization studio wants that number, and its developer starts the stopwatch at the time of the incoming request from Anthropic. On days when deliveries were retried, the response times look suspiciously quick.

A Claude Managed Agents webhook involves two clocks. The payload's `created_at` field, for example `"2026-03-18T14:05:22Z"`, is when the event occurred. It does not record when the delivery was attempted. The clock for the attempt is the `webhook-timestamp` header.

For a `session.status_idled` event, which fires when the agent is awaiting input or is paused at its session budget, the stopwatch should start at `created_at`. A retry is a later attempt at the same event, so starting from the attempt shortens the measured wait. `webhook-timestamp` is the value to log when the question concerns delivery timing itself.